A startup building a travel-booking agent is choosing among platforms. The founders want a hosted agent whose model calls are tied to one geography, and their first thought is Claude Models on Google Cloud (Anthropic managed).

The control they need is data residency, expressed through `inference_geo` with the value `"us"` or `"global"`. Its coverage differs by platform. On Claude Models on Google Cloud (Anthropic managed), it is listed for the Messages API only. The Claude API and Claude Platform on AWS each list it for both the Messages API and Claude Managed Agents.

For a Managed Agents agent with a geography pinned in its model configuration, the listed options are therefore the Claude API and Claude Platform on AWS. If the founders stay on Google Cloud (Anthropic managed), the listed path is `POST /v1/messages` with `inference_geo` on each request, using a supported model such as Claude Opus 5.